**Claude Sonnet 5 and its August 2026 price decision**

Claude Sonnet 5 kept its rate of $2 / $10 USD per MTok (million tokens) under an announcement that Anthropic made on August 10, 2026. That rate had been introductory pricing and became the standard price. A move to $3 / $15 USD per MTok had been scheduled for September 1, 2026, and the announcement stated that it would not occur.